**Can anyone enable Enterprise Frontier Safeguards, and can we pass it on to our customers?**

*I thought this was self-serve for every account. We build a product on Claude Models on Google Cloud (Anthropic managed), and we're also in the Cyber Verification Program, if that matters.*

It isn't open to everyone. Enterprise Frontier Safeguards (EFS), in beta, goes only to eligible organizations, and if Anthropic hasn't approved yours, you apply first.

EFS is limited to your organization's internal use. Offering it to your customers requires Anthropic to approve your company for that.

The Cyber Verification Program is compatible with EFS. Certain other Anthropic access programs aren't, so let your Anthropic account team or Anthropic support know which programs your organizations take part in.